# Messages between sessions in the Claude Agent SDK for TypeScript

A cross-session message is one that a session sends to a different session, called its peer, with `SendMessage`. Three releases of the Claude Agent SDK for TypeScript shaped how such a message is delivered, labelled and declined.

Version 0.3.224 set the delivery rule. It added the `crossSessionInbound` and `dialogExpiry` settings. A message sent to a session running with bypassed permissions was held for the user's approval, while messages to other sessions were delivered automatically. The same release added `subkind: 'peer-send-message'` to the `task-notification` member of `SDKMessageOrigin`. That marker tells a host, meaning the application that embeds the SDK, that a notification was raised by a cross-session `SendMessage`.

Version 0.3.234 added a way for two sessions of the same permission class to talk. When the host injects a peer `origin`, that origin may declare the sending session's permission class in `fromMode`. If the recipient is a session that runs without asking, and the message comes from the same class, the message is delivered.

Version 0.3.238 made a rejection visible. Before it, a peer message that the session's receive-side policy declined produced no lifecycle frames, so a host watching `command_lifecycle` had nothing to observe. The release added the `command_lifecycle` state `refused` for this case. The state is terminal, so a host tracking the message can treat it as that message's final outcome.